**503 from the Plugins API. Give up or keep trying?**

Try again, but not forever and not for every request. A `503` from the Claude Enterprise Plugins API is usually a temporary failure. Retry with backoff, meaning you wait longer between attempts, and stop at a retry limit that you pick yourself.

Check first that the request is safe to repeat. Reads, marketplace validation, served-version changes, and setting an installation setting or a marketplace default all are. An upload is different: it might have been stored despite the `503`, so keep it out of an automatic retry loop. A repeated deletion returns `404` if the first one succeeded.